**Concurrent, packed, and still not finishing sooner**

*Question:* My Claude API summarization job already runs its independent tasks concurrently and packs multiple items per request. What sets the finish time now?

*Answer:* Rate limits do. For a job where finish time is what matters, running independent tasks at the same time and packing several items into each request (where the task allows) are the two moves to make, and once both are in place the job's time is bounded by rate limits. Look up the current limits when you estimate how soon the job can end. Since packing changes what the model reads, keep checking quality per item on your eval.